**Scope of the Claude directory submissions dashboard**

The submissions dashboard at claude.ai/directory/manage covers remote MCP (Model Context Protocol) servers that are listed in the Claude directory. What it displays is limited to your own organization's submissions. Two kinds of integration are outside its scope and never appear there: custom connectors, and local servers that are packaged as desktop extensions.